The "⋯" button in Claude for iOS sits in the top right corner and provides a way to delete the conversation that is currently open. On consumer products such as Claude Free and Claude Pro, the user taps "⋯," taps "Delete," and then confirms. This route is an alternative to touching and holding the conversation in the chat list.